**Covering every release between yours and the target**

Skipping versions of self-hosted Claude Managed Agents saves installs, but the changes those versions introduced still apply. Work through the "From" changes, grouped by starting release, for your own release and each newer one. Rarer changes and security fixes that require new keys are recorded elsewhere, in each later release's entry of a file inside the new archive. Use Anthropic's upgrade documentation for the procedure, and use that file, `CHANGELOG.md`, for those entries.